**Why can't the Managed Agents MCP connector see my MCP server on localhost?**

*I assumed the connector dials out from my sandbox, since I self-host it. My server answers fine from that machine.*

The connection doesn't start in your sandbox. In Claude Managed Agents (beta), the MCP connector opens its connections to MCP (Model Context Protocol) servers from Anthropic's side. So the test that matters is whether Anthropic can reach an HTTP endpoint for your server. There are two ways to satisfy that: expose the endpoint directly, or put an MCP tunnel in front of it. A server that answers only on your own network meets neither condition. For that case, have your self-hosted sandbox worker act as the MCP client and offer the server's tools to the agent as custom tools.